Where Conditional Access device or token-protection policies apply, Claude Desktop on 3P can run Vertex Workforce Identity sign-in through the operating system's Microsoft Entra broker, which can satisfy them. macOS uses Company Portal and Windows uses Web Account Manager; Linux is not supported. The identity provider must be Microsoft Entra ID, the application registration needs the broker redirect URIs, and the `issuer` in `inferenceVertexWorkforceOidc` must be `https://login.microsoftonline.com/{tenant-id}/v2.0`. To select this flow, set `inferenceVertexWorkforceAuthFlow` to `broker`.